About 5 minutes after an agent finishes its turn, the session's sandbox pod disappears under the default settings of self-hosted Claude Managed Agents on Kubernetes. To see it, run `kubectl -n cma get pods` within that window, and it appears beside the dispatcher. If it is missing, ask the agent to run `hostname` again and look for a pod with the name it reports. When following the quickstart to start that session, swap its `compose-sandbox` environment for the one the charts create, `default`.